To offer a Claude-powered product to enterprise customers on the Claude Marketplace, a company first has to apply. Eligibility and next steps are discussed afterward, when Anthropic's team follows up with the applicant. The application itself is made by registering interest, and the channel for doing so is the Claude Marketplace partner waitlist.